**Same keystroke, different consequences**

A key press that is harmless in a calculator can send a message in a chat application, and a click that selects text in an editor can complete a purchase in a store window. The beta computer toolset (Claude SDKs for Python and TypeScript) delivers all of these as ordinary `key`, `type` or `left_click` calls. Let the reachable applications determine which tools a person has to approve, because the function that gates them, `confirm`, receives only the tool and its input and has no view of the display.